`chat_loop` is the interactive prompt of the Python client in the 2026-07-28 Model Context Protocol (MCP) client tutorial, and it treats a few inputs specially. Typing `quit` exits, as does reaching end of input, which raises `EOFError`. Typing `clear` empties `self.messages`, the stored conversation, and prompts again. An empty line is ignored. Other text is sent to Claude as a query.

```python
try:
    query = (await asyncio.to_thread(input, "\nQuery: ")).strip()
except EOFError:
    break

if query.lower() == "quit":
    break
if not query:
    continue
if query.lower() == "clear":
    self.messages.clear()
    print("\nConversation cleared.")
    continue
```